Searching the OAuth 2.1 rules for a parameter meaning "issue me a refresh token," Daniel, a freelance developer writing a Model Context Protocol (MCP) client, finds nothing and wonders what he missed.

He missed nothing. As SEP-2207 (an MCP proposal created on 2026-02-04) explains, pure OAuth 2.1 has no standard mechanism for a client to explicitly request a refresh token. The Authorization Server decides whether to issue one, based on its own policies and on the client's capabilities, such as the `refresh_token` grant type in client metadata. OpenID Connect (OIDC), and Authorization Servers that adopt its convention, add the `offline_access` scope so a client can ask explicitly, on top of that OAuth logic. On a pure OAuth server, Daniel's signal is his client metadata; on one that adopts the convention, the scope is available too. The current MCP specification remains authoritative.